**We deploy schema updates to our `search` tool while long Claude Mythos 5.1 conversations are still open, and we can't adopt betas. What are the options?**

You have two. On the Claude API, preserved thinking ties each `thinking` block to the tools sent when it was produced, so rebuilding a same-name tool's schema or description invalidates it. Without a beta, either keep sending the first-sent bytes for the life of each conversation and accept that its definition is stale, or offer the changed version under a new tool name. An append-only change under the same name exists only with the `inline-tools-2026-09-15` beta, where a `tool_addition` carries the new definition.